**From Problem to Outlook: The Stages of Intuit's Work with Claude**

Anthropic's case study on Intuit, the global financial technology platform for consumers and small businesses, can be followed in four stages. Nhung Ho, Intuit's Vice President of AI, comments on three of them.

1. **The problem.** Ho said that doing taxes carries a lot of fear, because people worry about unintentionally making a mistake. Intuit's stated wish was to build experiences that help customers "feel much more confident at every step."

2. **The integration and its optimization.** Intuit integrated Claude into its AI financial assistant to generate clear and accurate tax explanations for millions of TurboTax customers. To further optimize Claude's performance for TurboTax, it collaborated extensively with Anthropic's team. By Ho's account, Anthropic gave Intuit "direct access to expert researchers," and the close partnership was "instrumental in pushing output quality for our customers."

3. **The outcome in 2024.** The case study credits the integration with driving more customers to successfully file their taxes in 2024 and with boosting helpfulness ratings. It speaks of Claude in general and gives no model version.

4. **The outlook.** Ho described Intuit as "incredibly excited" about Anthropic's current Claude models and about future developments. The reason Ho gave was that "each advancement has the potential to unlock more capabilities," which is a statement about potential and not a report of results already achieved.